Hana maintains a shared Terraform module for several product teams. One team needs an extra beta header value sent only when their skills are listed. She would rather not change the provider-wide setting, and she wonders whether a local value would wipe out what the provider already sends.

The `anthropic_beta_skills` data source in the Anthropic Terraform provider (`anthropics/anthropic`, public beta) has an optional `betas` argument for this case. It is a list of strings to send in the `anthropic-beta` header. These values go out in addition to the `betas` set on the provider, so the provider's values are still sent.

```hcl
variable "extra_betas" {
  type = list(string)
}

data "anthropic_beta_skills" "team" {
  betas = var.extra_betas
}
```

Hana leaves the provider configuration untouched and lets the team pass its own values through the variable.